When a marina's berth-allocation agent seems stuck, the harbor office's habit is to force the process dead and start it again. Afterwards the agent has forgotten its latest notes, and new jobs using the same notes are refused. The agent runs in a Claude Managed Agents self-hosted environment, where the SDK worker `EnvironmentWorker` keeps a working copy of each memory store under `/mnt/memory/`. A killed worker runs no teardown at all. Edits it had not yet synced are lost, and the directory it leaves behind blocks the next session attaching that store until someone removes it. The correct stop procedure is to send SIGTERM and allow at least 30 s before any hard kill. SIGTERM only helps if the application wires it to cancellation, since the worker has no signal handlers of its own. Once cancelled, it uploads changed files and deletes the directories.